While trimming an example agent's configuration, hobbyist programmer Ingrid finds a dated tools line and considers deleting it so the defaults apply. She wants to know whether it does anything.

It does, and it should stay. The agent in the self-hosted Docker demo of Anthropic's claude-quickstarts repository, defined in `agents/sandbox-demo.md`, pins its toolset:

```yaml
tools: [{type: agent_toolset_20260401}]
```

`agent_toolset_20260401` is the toolset served by `ant beta:worker run`, the worker process that is the entrypoint of each per-session container. That worker serves `bash`, `read`, `write`, `edit`, `glob` and `grep`. A server-default toolset includes tools the worker does not own, and the session stalls on them. Pinning matches the agent's tools to what the container serves.

Ingrid keeps the line, makes her other edits to the file, and runs `ant apply` again to publish a new version of the agent.